An electronics factory's inspection tool uploads a circuit-board photo and a spec sheet, then lets technicians ask Claude follow-up questions. The developer believes only system instructions can be stored for reuse and is considering squeezing the spec text into the system prompt.

That workaround is unnecessary. With prompt caching on the Claude API, the `cache_control` marker that ends a reusable prefix can go on any content block:

- system text blocks
- tool definitions
- message content blocks of type `text`, `image`, `tool_use`, `tool_result` and `document`

The photo can stay an `image` block and the spec sheet a `document` block in the user message. Adding this field to whichever of them comes last caches everything up to that point:

```json
"cache_control": {"type": "ephemeral"}
```

Prompts render as `tools`, then `system`, then `messages`, so a marker there also covers the tools and system prompt. Each request allows up to 4 markers.